**Getting new users at the moment they add a connector**

Someone finds a developer's connector in the Connectors Directory, or accepts a chat suggestion for it, but has no account with that developer yet. Claude can display a dialog box that offers **Continue with Claude**, so the person registers for the application with their Claude account during the same flow that adds the connector. This capability is sign-up from a connector, and it belongs to signing in with Claude, which is in beta.